**Must I wait for Claude to finish working before I remove a project?**

*Claude Enterprise admin here. A project in the new projects experience has work in progress. If I delete it through the Compliance API, does that work run to completion first?*

No. When Delete project removes a project in the new projects experience (`is_coordinated` is `true`), any of its sessions that is running stops. Once the call succeeds, the Compliance API no longer returns what it deleted, and the stored content is then erased. There is no recovery window, so export what you need first.

Erasure has exceptions: some remote sessions, some scheduled tasks, published artifacts, files left on users' computers, and some chats can remain. Certain sessions also block the delete, in which case you get 409 and nothing is deleted.